`idempotentHint` belongs to `ToolAnnotations`, the optional hints that describe a tool to clients in version 2026-07-28 of the Model Context Protocol (MCP) specification. When this boolean is `true`, calling the tool repeatedly with the same arguments has no additional effect on its environment. It defaults to `false`. The property is meaningful only when `readOnlyHint == false`, and its accuracy is not guaranteed.

```json
"annotations": {
  "readOnlyHint": false,
  "idempotentHint": true
}
```